**Worked example: tracing one task through a Messages API loop and a Managed Agents session**

Suppose the task is to write a script and run it, with `claude-opus-5-6` as the model and Python as the SDK language.

**Hand-written loop on the Messages API.** The program calls `client.messages.create()` with `model`, `max_tokens`, `messages` and `tools`. It appends `{"role": "assistant", "content": response.content}` to `messages`, then inspects `stop_reason`. A value of `"end_turn"` ends the loop. Otherwise, for each `tool_use` block, the program runs the tool, using a sandbox you provisioned if the tool executes generated code. It then appends a user message containing `{"type": "tool_result", "tool_use_id": block.id, "content": result}` and calls the API again with the longer history.

**Session on Claude Managed Agents (beta).** Assume `session` was created from an agent whose tools are `[{"type": "agent_toolset_20260401"}]`, the built-in toolset. The client opens the stream first and sends the task from within it:

```python
task = "Write a script that prints the first ten primes, then run it."

with client.beta.sessions.events.stream(session.id) as stream:
    client.beta.sessions.events.send(
        session.id,
        events=[{"type": "user.message", "content": [{"type": "text", "text": task}]}],
    )
    for event in stream:
        if event.type == "session.status_idle":
            break
```

Any file operations, bash commands and code execution for this task take place in the session sandbox with no dispatch code on the client. The `for` statement only reads events and exits on `session.status_idle`, the signal that the agent has nothing left to do. If the agent also had custom tools, the client would handle `agent.custom_tool_use` events and run those tools itself.